**Q: I inherited a Docker Compose deployment of self-hosted Claude Managed Agents with an override file, an egress file, and a non-default project name. How should I set up my terminal before running rollback commands?**

Export two variables. `COMPOSE_FILE` must list every Compose file that the stack uses, and that includes `docker-compose.yml` and any `docker-compose.override.yml`, not only the extras. `COMPOSE_PROJECT_NAME` holds the custom project name. For your stack, with `my-project` replaced by the real name:

```bash
export COMPOSE_FILE=docker-compose.yml:docker-compose.override.yml:docker-compose.egress.yml
export COMPOSE_PROJECT_NAME=my-project
```

In the same terminal, run `unset ANTHROPIC_BASE_URL ANTHROPIC_API_KEY ANTHROPIC_AUTH_TOKEN`, or Compose passes those values to your server for model calls. The setup is needed both to redeploy the old release and to turn idle cleanup back on afterward.